Roofing contractors use a command-line estimator that explains how it works out rafter length and shingle quantities. In the terminal, the formulas show up full of backslashes, dollar signs and braces such as `\frac{}{}`.

Those symbols are LaTeX, a markup notation for math. Claude's latest models default to it for mathematical expressions, equations and technical explanations. To get plain text from the Claude API, add instructions that rule out the markup and name the characters to use. In Python, with Claude Opus 5.6:

```python
client = anthropic.Anthropic()

plain_math = r"""Format your response in plain text only. Do not use LaTeX, MathJax, or any markup
notation such as \( \), $, or \frac{}{}. Write all math expressions using standard text
characters (e.g., "/" for division, "*" for multiplication, and "^" for exponents)."""

message = client.messages.create(
    model="claude-opus-5-6",
    max_tokens=1024,
    system=plain_math,
    messages=[
        {"role": "user", "content": "Show the formula for rafter length from rise and run."}
    ],
)

print(message.content)
```

The instruction asks for "/" to divide, "*" to multiply and "^" for exponents, so rise squared is written `rise^2`.